People who triage AI use cases, write impact assessments, review vendor AI or monitor policy are the stated audience for one plugin in Anthropic's claude-for-legal repository, `ai-governance-legal`. Someone who begins setting it up and does not work in AI governance is offered another route. The setup skill, `cold-start-interview`, sends that user to this command:

```
/legal-builder-hub:related-skills-surfacer
```